**Q: What's inside `details` on Claude Files API errors? I'm typing the responses.**

Each of the three documented Files API errors has its own `details` object type, and each type holds an `error_code` matching the error it belongs to:

```
details: FileNotDownloadableErrorDetails
  error_code: "file_not_downloadable"

details: StorageQuotaExceededErrorDetails
  error_code: "storage_quota_exceeded"

details: FileExpiredErrorDetails
  error_code: "file_expired"
```

`FileNotDownloadableErrorDetails` and `StorageQuotaExceededErrorDetails` accompany errors sent with HTTP status 400, while `FileExpiredErrorDetails` accompanies the 404 returned once a file's `expires_at` has passed. In the Claude Files API reference, `error_code` is the one field shown for each of these objects.